**Comparing the Document-Producing Components of Meeting Prep Agent**

Meeting Prep Agent, a plugin in the Claude marketplace on claude.com, is presented as supplying a briefing pack before every client meeting. Its full contents are client-report, client-review, investment-proposal, pptx-author and meeting-prep-agent. Three of the five can be compared by the kind of document each one produces.

| Component | What it produces | When it fits |
|---|---|---|
| client-report | A professional performance report for clients | Quarterly or annual distribution |
| investment-proposal | A professional investment proposal | Pitching new clients |
| pptx-author | A .pptx file written to disk | Managed-agent sessions with no open Office app |

Audience separates the first two. A report from client-report is client-facing and presents portfolio returns, allocation breakdowns and market commentary; "client report" is among the phrases that trigger it. A document from investment-proposal addresses prospective clients and sets out four things: the approach the firm takes, the allocation it proposes, the outcomes that are expected and the structure of its fees. Allocation therefore appears in both, as breakdowns in the report and as a proposed allocation in the proposal.

The third component differs in kind, because its description concerns how a file gets made and not what subject the file covers. The pptx-author component works headless, meaning that it produces the .pptx file on disk instead of driving a live PowerPoint document. That method is intended for managed-agent sessions in which no Office app is open.